**Q: I was going to paste the intro paragraph of my README into the description in `server.json`. More detail helps people find the server in the MCP Registry, right?**

A paragraph is likely too long. The MCP Registry, currently in preview, caps the `description` field of `server.json` (your server's metadata file) at 100 characters, and anything longer fails validation. Write a short statement of what the server does, like this one for a weather server:

```json
"description": "An MCP server for weather information."
```

Check the field after `mcp-publisher init` generates the template and trim it if it runs over the limit. The `mcp-publisher validate` command validates `server.json` without publishing it.